MVB Bank chose Claude because Anthropic's approach to safety matched the oversight that a regulated bank works under, according to Anthropic's case study. The bank also tested several AI models. Joel Hawks, MVB's SVP of AI, Automation, and Data, said: "Claude handles natural language remarkably well, far better than the other models we tested." He added that Claude breaks complex documents such as loan files, regulations and policies into relevant summaries that the bank's teams can act on.